A developer who points Claude Code at Claude Platform on AWS, Microsoft Foundry, Amazon Bedrock, or Google Cloud (Google managed, the Google-operated offering in Agent Platform) does not need to disable two kinds of reporting to Anthropic, because telemetry and error reporting start turned off there. Certain other traffic continues to go to Anthropic under these defaults, and an opt-out exists for it.